The Todoist plugin for Claude lists eight tools whose names do not mention tasks, projects, comments or sections. They are `search`, `fetch`, `fetch-object`, `delete-object`, `find-activity`, `get-overview`, `list-workspaces` and `manage-assignments`. Two of them, `fetch-object` and `delete-object`, refer to an object without naming a specific type. The eight account for a third of the 24 tools on the plugin's Claude marketplace listing.